A test suite that imports a library's internals cannot survive a move to another language. The feasibility calls of the Claude Code Migration Kit predicted this for one target, and so Step 6 of that migration relied on a parity referee, a comparison between the port and the original implementation. The target was toml 0.10.2, an MIT-licensed, zero-dependency PyPI package of 1,425 lines across 5 files, translated from Python to TypeScript in a sandbox on 2026-06-10 as the kit's Run 1.